Having Claude drive a Mac's graphical apps from the Claude Code CLI takes an interactive session. A non-interactive run can't do it, even when the operating system, plan and claude.ai authentication all qualify. The session type is therefore one of the items to check when the built-in `computer-use` server is unavailable, and the setting that rules it out is the `-p` flag.